To find out which contents of your own bucket depend on the bucket's key alone, sort them by data type. On Claude Platform, with customer-owned storage and a customer-managed key (CMEK) on the same workspace, two types have no CMEK encryption in the bucket: Transcripts and Safety Cases. The type that carries both encryptions, one from the key attached to the workspace and one from the bucket's key, is Sealed Safety Data.